**Q: I'm new to copyright disputes. My understanding is that a DMCA counter-notice gets my content restored unless the person who complained takes me to court. Have I got that right?**

That matches how the takedown skill in Anthropic's claude-for-legal ip-legal plugin describes it. According to the skill, a counter-notice puts removed content back up unless the original sender of the takedown sues within 10–14 business days. Because the sender's way to keep the content down is to file suit, the skill calls counter-notices "the step before litigation." Its counter mode, run with `/ip-legal:takedown --counter`, therefore checks that you made the decision deliberately and with attorney input before it drafts anything.